**Could someone show a working config? I want Claude to browse our docs site and our wiki, and no other sites.**

For the built-in browser in Claude Desktop on third-party (3P), turn the browser on, set the default policy to `block`, and list the sites Claude may open:

```json
{
  "builtinBrowserEnabled": true,
  "builtinBrowserDefaultDomainPolicy": "block",
  "builtinBrowserAllowedDomains": ["docs.example.com", "wiki.example.com", "*.wiki.example.com"]
}
```

The wiki appears twice because the wildcard entry covers its subdomains but not `wiki.example.com` itself. This JSON form is what a bootstrap server and the Linux managed file use; a macOS profile or the Windows registry has its own value types. The policy doesn't apply to `localhost` or other loopback addresses.